**I swapped the model for a single Claude Managed Agents session and left effort out, figuring the session inherits it from the agent. Correct?**

It does not inherit it. In Claude Managed Agents (beta), a per-session `model` override, passed through `agent_with_overrides` on session create, does not carry over the agent's own `effort`. An override with no `effort` runs at the default effort level of the model that it names. To control the level, put `effort` in the override, where it sets the session's effort level. In Python:

```python
agent={
    "type": "agent_with_overrides",
    "id": "agent_abc123",
    "model": {"id": "claude-opus-5-6", "effort": "xhigh"},
}
```

The accepted levels are `low`, `medium`, `high`, `xhigh` and `max`, given as a string or as `{type: "<level>"}`.